**Q: I'm building an internal tracker that mirrors our Security posture attestations. Which statuses should it allow, and what gets saved next to the status?**

Allow three: Completed, Accepted risk, and Failed. An attestation on the Security posture page in claude.ai records how your organization stands on a security control, and its value is one of those three. Anthropic stores the value as one of the attestation's fields. The fields also identify the control, record when the attestation was made and its end date if it has one, and hold the account of the person who attested. A written answer saved with the attestation is stored as a separate part, called the comment.